A two-person team building a crossword-hint app has never run a cloud bucket and would rather not start. Their plan is to switch on Anthropic's extra safeguards and let Anthropic hold whatever data results.

That plan doesn't work with Enterprise Frontier Safeguards (EFS), which is in beta. EFS defines a data category called Sealed Safety Data, made up of prompts, responses, and model reasoning, encrypted in Anthropic's format. For this category EFS requires customer-owned storage, meaning a bucket in the customer's own cloud account. Anthropic-managed storage isn't an option for it.

So the team needs a bucket before going further. On Claude Platform it can be an Amazon S3 or a Google Cloud Storage bucket: they create it together with its encryption key and roles, then connect these in the Claude Console.